**One field to check, whichever kind of tool was called**

Built-in, MCP and custom tool calls in a Claude Managed Agents session raise different events, but the permission information sits under the same name in each. For a built-in call (`agent.tool_use`) or an MCP call (`agent.mcp_tool_use`), it reads `allow`, `ask` or `deny`, in most cases next to `evaluation`. For a custom call (`agent.custom_tool_use`), it tells the client whether to execute the tool and reply with `user.custom_tool_result`. The shared field is `evaluated_permission`.